Most feedback on Jonah's indie game is easy to answer, and his tool on Claude Platform drafts those replies with Claude. The awkward ones are comments such as "ok I guess," which give almost nothing to respond to. All the samples in his prompt are long, detailed comments.

Jonah should include an unusual message among the examples in his prompt. An example, a message paired with the reply wanted, can show Claude what to do with a hard case. A coffee company does it with a review that says only "Meh.":

```text
<example>
Product: House Espresso, ground
Rating: 3 out of 5
Review: Meh.

Fair enough. Tell me how you brew it and I'll point you at a better bag.
Sam
</example>
```

Jonah writes his own answer to "ok I guess" and adds that pair to his set.